Rania maintains an internal tool server for her company's support team. It is built on the Model Context Protocol (MCP), and she keeps patching around the same missing capability. She thinks the protocol itself should change in a major way, and she wonders how to put that idea forward in a form the project will consider.

The route she needs is a Specification Enhancement Proposal, or SEP. SEPs are the primary mechanism for proposing major changes to the Model Context Protocol. Each one provides two things: a concise technical specification of the proposed feature, and a rationale for it. Rania should therefore write up exactly what she wants changed and why it is worth changing. The SEP index on the Model Context Protocol docs site lists existing proposals and links to a "Submit a SEP" guide that explains how to submit her own.